A prior authorization review needs three lookups early on: whether the provider's credentials check out, whether the diagnosis codes are valid, and which coverage policy applies. Making those calls in parallel saves time compared with waiting for each one in turn. For that reason, Anthropic's Prior Authorization Review skill (in the anthropics/healthcare repository on GitHub) directs Claude to execute the NPI, ICD-10 and CMS Coverage MCP connector searches concurrently. The instruction applies to Step 2 of Subskill 1, named Intake & Assessment.